# Troubleshooting `anthropic_beta_claude_tag_slack_channel`

These cases concern the resource in Anthropic's public beta Terraform provider that manages a Slack channel set up for Claude Tag. Its `settings` argument holds the channel's own settings, and Terraform clears most stored settings that this argument omits.

**The apply failed while clearing a setting.** Check two settings. The API can refuse to clear `guest_policy`, which governs Claude's behavior while a Slack guest is in the channel. It refuses to clear an `environment_id` that names a restricted runner pool. In both cases the failed apply changes nothing. Add the stored value to `settings` and apply again.

**You do not know what the channel stores.** For a channel already set up for Claude Tag, import it and run a plan before the resource takes it over. Any stored setting you want to keep then goes into `settings`.

**The API no longer accepts a beta value.** The resource's optional `betas` list supplies extra values for the `anthropic-beta` header, on top of the provider's `betas` and `experimental-claude-tag-2026-10-21`, which is always sent. Correct the list and run this command:

```
terraform apply -refresh=false
```

Editing only that list is an in-place update.

**`updated_at` moved, yet no setting looks different.** This can be normal. The read-only attribute gives the time Claude Tag's record of the channel last changed. It moves with every setting change and can also move when something no response holds has changed, so treat a later value as a reason to read the channel again.

**A Bundle was attached or detached and `updated_at` stayed put.** That action alone does not move the timestamp.